**Redact and its three intended uses**

Redact is the memory version operation in Claude Managed Agents (beta) meant for compliance workflows. Typical uses are taking out leaked secrets, taking out PII, and fulfilling user deletion requests. A memory version is an immutable record created by each change to a memory. Redacting one scrubs its content, and the audit trail showing who did what and when is preserved. One version is out of reach: the current head of a live memory, which must be superseded by a newer version, or have its memory deleted, before redact can be used on it.